**Finding a setting from its short name**

On her first week at a logistics company, Adaeze gets a chat message from a teammate: "Turn on useTerminal if you like the command line better." She opens VS Code's settings and is unsure what exact name the option goes by, or whether other options follow the same pattern.

All settings of the Claude Code VS Code extension share one naming rule. Each full name begins with the prefix `claudeCode.`, followed by the short name. The option her teammate meant is `claudeCode.useTerminal`, which launches Claude in terminal mode instead of the chat panel.

To change any extension setting, Adaeze opens VS Code's settings with `Cmd+,` on Mac or `Ctrl+,` on Windows and Linux, then searches for the full name. The same rule turns `autosave` into `claudeCode.autosave` and `hideOnboarding` into `claudeCode.hideOnboarding`.